Running a whole pipeline on a single model gives up either quality or cost, in the view of the team that built Kepler Finance. Their remedy is to send complex reasoning to Claude Opus and to send constrained, high-throughput tasks to Claude Sonnet; as of Anthropic's April 30, 2026 article, Kepler did this with Opus 4.7 and Sonnet 4.6. The Kepler team lists the advice among its best practices as "Match models to stages".